A candle maker with no legal training wants to warn off an imitator and has no lawyer yet. For non-lawyer users, the cease-desist skill in the ip-legal plugin (Anthropic's claude-for-legal repository) tells Claude to extend its pre-delivery warning gate. The addition asks whether an attorney has reviewed the cease-and-desist letter and, if not, supplies a one-page brief: parties, rights asserted, infringing conduct, demand, posture, flagged risks, what could go wrong and specific questions for the attorney.

To find counsel, it calls the professional regulator's referral service the fastest starting point: the state bar in the US, the SRA/Bar Standards Board in England & Wales, the Law Society in Scotland, NI, Ireland, Canada and Australia, or the local equivalent. It adds that the ABA IP section, state IP associations (US), CIPA/ITMA (UK) and equivalent bodies maintain referral rosters for trademark and copyright practitioners.